**The `slch_` identifier at the channel level of a Claude Tag setting**

When the channel level is the origin of a Claude Tag Slack channel's model or reply mode, the Anthropic Terraform provider identifies that channel with a string beginning `slch_`. The string is read-only and is named `slack_channel_id`. Within the `anthropic_beta_claude_tag_slack_channel` data source it sits inside `sources.model.slack_channel` for the model setting and inside `sources.reply_mode.slack_channel` for the reply mode setting.

```
sources.reply_mode.slack_channel.slack_channel_id
sources.model.slack_channel.slack_channel_id
```